Identical problem wording on all three tiers is a requirement of the math reference in Anthropic's `k12-lesson-differentiation` skill, and re-typing a problem is ruled out. Answer boxes for problems are excluded as well, because each problem receives its work space automatically. To meet these rules, Claude fetches the problems singly from the shared data, writing `{"type": "from_shared", "key": "tN", "label": "N"}` for problem N and putting a workspace block after it.